An IT administrator at a film production company gets a request from an editor who wants to connect Claude to the studio's Files.com site. The editor's account can open only the folders for one project, and the administrator asks whether Claude would see more than that.

According to its Claude marketplace listing, it would not. The Files.com MCP connector, which brings a Files.com site into Claude, "uses your existing Files.com permissions and access controls." The listing draws the consequence directly: Claude can only work with the files and folders that the connected account is authorized to use. If the editor connects his own account, Claude's reach matches that account's reach, which here is the single project's folders. The limits come from the permissions already set in Files.com for the account being connected.